A freelance web developer is about to pay a former coworker for what the coworker calls "a block of Anthropic shares." He expects that once the money moves, he will be a part owner of the company that makes Claude, with whatever rights an owner has.

Payment alone does not produce that result. When someone purports to sell Anthropic shares without proper approval from Anthropic's Board of Directors, the transaction is invalid. Anthropic would not recognize the developer as a stockholder, and he would hold no stockholder rights. This follows from transfer restrictions in Anthropic's bylaws, which cover both preferred and common stock. Before sending anything, he should ask the seller for documentation of board approval, since Anthropic lists the inability to provide it as a reason for special caution.